`app.openLink({url})` opens a URL in a new browser tab on behalf of an MCP app widget, mediated by the host. Anthropic's `build-mcp-app` skill (in the `mcp-server-dev` plugin) prescribes it because `window.open()` and `<a target="_blank">` do nothing in the widget's iframe, whose sandbox lacks `allow-popups`. For anchors, intercept the click, call `preventDefault()`, then call `app.openLink`:

```js
card.querySelector("a").addEventListener("click", (e) => {
  e.preventDefault();
  app.openLink({ url: e.currentTarget.href });
});
```